Luis is moving his catering company onto the Claude Team plan from his individual account. A colleague told him to expect a tick box about his personal account during the upgrade, but he goes through the screens at claude.ai/upgrade and never finds one. His individual plan happens to be paused.

The missing box is a signal. When the "Keep your personal account separate" checkbox doesn't appear, the upgrade doesn't convert the existing organization in place. It creates a separate Team plan with a new organization ID.

This applies in three cases: subscriptions purchased via the Apple App Store, paused plans, and plans using unsupported currencies. Luis falls under the second one. If he continues, he ends up with a new Team organization that is distinct from his individual account. His colleague, who did see the checkbox, got the in-place default, where the organization ID stays the same.